**Where to find an option's preview HTML**

A server that wants to show rendered mockups for Claude's multiple-choice questions has to read the HTML from somewhere. In the AskUserQuestion HTML previews demo, built on the Claude Agent SDK in TypeScript, the path is `questions[].options[].preview`: each question holds options, and the `preview` field of an option holds its fragment. The field depends on this configuration:

```ts
toolConfig: { askUserQuestion: { previewFormat: "html" } }
```

The SDK strips `<script>` and `<style>` tags first, and some options arrive with no preview at all. The data reaches the application at the moment Claude calls `AskUserQuestion`, through the `canUseTool` callback.